**Global privacy controls and Anthropic websites**

Global privacy controls, enabled in the visitor's browser, are one of three ways to control how and when personal data is shared or used on Anthropic websites. The second is "Terms and policies > Privacy choices" in the anthropic.com footer, and the third is "Settings > Help > Your privacy choices" in the overflow menu of claude.ai. Necessary cookies, which provide basic functionality, cannot be refused.